One retention policy can cover Claude traffic sent to Anthropic's own endpoint, to AWS and to Google Cloud, as long as the right offering is used on each cloud. On AWS, that offering is Claude Platform on AWS, not Amazon Bedrock. On Google Cloud, it is the Anthropic managed version of Claude Models on Google Cloud, not the Google managed one. Each of these two follows the data retention policy of the first-party Claude API, with Anthropic as data processor.